**Moving the C# MCP authorization example off localhost**

As written, the C# server in the Model Context Protocol (MCP) authorization tutorial for protocol revision 2026-07-28 listens only on localhost and rejects requests with any other `Host` header:

```csharp
var allowedHosts = "localhost;127.0.0.1;[::1]";

app.Run("http://localhost:3000");
```

A new listen address, such as `http://0.0.0.0:3000`, replaces the URL passed to `app.Run`. Accepted host names, written without scheme or port, go in `allowedHosts`. Accepted browser origins, written with their scheme, go in `allowedOrigins`.